# Porting note: where a null sits in a Managed Agents update

Teams moving agent-management code between SDKs for Claude Managed Agents (beta, header `managed-agents-2026-04-01`) need to preserve the position of each null, because position decides its effect. An agent is a versioned configuration, and its `multiagent` block controls delegation to subagents and dynamic workflows. Some agent behavior differs on Amazon Bedrock.

Suppose the original is this Python SDK call:

```python
cleared_agent = client.beta.agents.update(
    agent.id,
    description=None,
    metadata={"team": None},
    multiagent={"type": "multiagent_20261001", "workflows": None},
)
```

The port must do the same three things: clear the description, delete the `team` metadata key, and reset `workflows`.

**A null on a metadata key deletes only that key.** Metadata merges key by key. Supplied keys are added or updated, and keys that are not mentioned remain.

**A null inside `multiagent` resets one setting to its default.** Dynamic workflows default to on, so the call above enables them. A port that reads this line as "disable workflows" is wrong.

**A null for `multiagent` itself clears the whole block.** The call above does not do this. When you do want it, the spelling depends on the language:

| Language | Clears the block |
| --- | --- |
| JSON | `"multiagent": null` |
| Python | `multiagent=None` |
| TypeScript | `multiagent: null` |
| Ruby | `multiagent: nil` |
| Java | `.multiagent(Optional.empty())` |
| C# | `Multiagent = null` |
| Go | `Multiagent: param.NullStruct[anthropic.BetaManagedAgentsMultiagentParamsUnion]()` |
| PHP | `requestOptions: ['extraBodyParams' => ['multiagent' => null]]` |
| Rust | `.multiagent(Nullable::Null)` |